# Troubleshooting setup of the Microsoft 365 connector for Claude

**The connector is in the Connectors list, but members can't connect yet.**
On Team and Enterprise plans, adding the connector is only half of the setup. An Owner adds it under **Organization settings > Connectors** by finding **Microsoft 365**, choosing an option such as **Make available to org members** or **Connect for your team** (sometimes under **Admin**), and selecting **I understand** on the **Microsoft Entra Admin setup required** notice. Members can connect only once a Microsoft Entra Global Administrator has also approved it.

**Someone on a Pro plan asks who has to set it up.**
Free, Pro, Max, and Ultra plans require no setup inside Claude. A Global Administrator still has to approve the connector for the tenant (the organization in Microsoft Entra), and the person needs an active Microsoft 365 account in that tenant.

**The page after an admin consent link shows an error.**
Judge the result by the address bar. If the address contains `admin_consent=True` and carries no `error` parameter, the approval succeeded regardless of what the page displays.

**You aren't sure the consent links were built correctly.**
A Global Administrator without a Claude account opens one link per app, after both apps have been added to the tenant. `YOUR_TENANT_ID` is replaced with the Directory (tenant) ID from **Entra admin center > Overview**. The first link is for M365 MCP Client for Claude and the second for M365 MCP Server for Claude:

```text
https://login.microsoftonline.com/YOUR_TENANT_ID/adminconsent?client_id=08ad6f98-a4f8-4635-bb8d-f1a3044760f0
https://login.microsoftonline.com/YOUR_TENANT_ID/adminconsent?client_id=07c030f6-5743-41b7-ba00-0a6e85f37c17
```

Each app needs its own **Accept**. The consent screen lists all requested permissions, including those that allow Claude to change content.